Does a declined request cost anything on the Claude API? A billing change on June 2, 2026 removed the charge for one specific case, in which Claude has generated no output at all by the time the request is refused. An application can recognize the refusal by looking at the response's stop reason, which reads `stop_reason: "refusal"`.